**Q: I assumed the analysts in the research-desk workshop call some memory API whenever they want to save a note. Is that how it works?**

It isn't. The workshop, a Claude Managed Agents exercise in Anthropic's cwc-workshops repository, puts it this way: "Memory isn't a separate API the agent calls; it's a filesystem the session is born with." You set this up in Act 3, in the stub `TODO(workshop-5)` in `src/lib/analysis.ts`. When the code creates an analyst session, it attaches the shared desk memory as a `memory_store` resource with `read_write` access and mount instructions. From then on the memory is a mounted filesystem in that session.